Customers of a camping gear outfitter ask where their tents are, and the lookup code already sits in the worker of a self-hosted sandbox under the name `get_order_status`. The agent has never been told that it exists.

In Claude Managed Agents (beta), a tool that your own code runs is a custom tool, and it has to be declared in the agent's `tools`. The entry carries `"type": "custom"`, a `name`, a `description` and an `input_schema`, which is an object schema with `properties` and `required`:

```json
{
  "type": "custom",
  "name": "get_order_status",
  "description": "Look up an order in the internal fulfillment system by order ID.",
  "input_schema": {
    "type": "object",
    "properties": {
      "order_id": { "type": "string", "description": "The order ID" }
    },
    "required": ["order_id"]
  }
}
```

The `name` must match the tool the worker registers. A declared tool that no worker or client serves pauses the session with `requires_action`.